**Why require approval for external contributors**

Making workflows wait until a maintainer has reviewed a pull request is what GitHub's "Require approval for all external contributors" option achieves. Anthropic recommends that repository setting to users of its claude-code-security-review GitHub Action. The recommendation accompanies a warning in the README: the action has no hardening against prompt injection attacks, so trusted PRs are the only ones it should review.